When a business team asks for an NDA (non-disclosure agreement) covering AI training data, biometric data or similarly unusual subject matter, the request is meant to be escalated and not answered from a template. Escalation also follows if government classified information is involved, if the other party is a competitor, or if the business context points to a potential M&A transaction. This list of NDA request triggers comes from the legal-response skill in Anthropic's Legal Productivity Plugin.